**Why a subagent asking for `auto` or `bypassPermissions` can fall back**

In a Claude Code session that runs in `default` or `dontAsk` mode, a custom subagent normally gets the mode it requests. It may instead end up in the main conversation's mode. This happens, for example, when it requests `auto` but cannot use auto mode, as when `disableAutoMode` appears in a settings file or its model lacks auto mode support. From Claude Code v2.1.267 on, it also happens when the subagent requests `bypassPermissions`. The field that carries the request is `permissionMode` in the subagent's frontmatter.